An interactive fiction game streams each scene from the Claude API and allows a backup model to answer. After every scene, the game must decide whether it can send just the player's next move.

The game combines message threads (beta, header `message-threads-2026-08-12`), which store the conversation on the server, with server-side fallback through `fallbacks`. The checks run in this order:

1. Read `stop_reason`. With `"refusal"`, or `"schema_enforcement_failed"` (possible on models later than Claude 5.5), don't continue; start a new thread without the problem turn or response.
2. Otherwise, search `usage.iterations` for a `fallback_message` entry. On a stream, take it from the final `message_delta` event.
3. With no such entry, continue from the response `id` as usual.

An entry means that a fallback model wrote the scene. Because a thread keeps one model, that turn wasn't stored, and the game needs a new create request.